**Glossary: storage terms in self-hosted Claude Managed Agents**

**Access.** Self-hosted Claude Managed Agents is requested through your Anthropic account team. A person who belongs to a Claude Console organization that already has access signs in to the Claude Console and switches to that organization.

**Working directory.** The place in the sandbox where an agent keeps its files. Its path is `/workspace` on Kubernetes and Docker Compose. No API serves this directory, so the method for moving files follows from what runs the sandboxes: Kubernetes or Docker Compose, a worker that you start, or a container that you start for each session.

**Session volume.** The storage behind `/workspace` on Kubernetes and Docker Compose. There is one for each session. It outlasts the sandbox: when a session goes idle the sandbox stops, and the sandbox that starts next finds the same files. On Kubernetes, the volume stays until the session ends or passes an idle limit of your choosing.

**Idle session.** On Docker Compose, a session that is idle and has no tool call waiting has its volume removed 7 days after its last turn.

**Waiting session.** A session with a tool call that your client or a worker has yet to answer. On Docker Compose it holds on to its volume for the whole wait.

**`CMA_SANDBOX_WORKSPACE_KEEP`.** A variable in the Docker Compose `.env` file. It sets how long an idle session keeps its volume and takes days or hours, such as `12h` or `30d`.

**`CMA_SANDBOX_MAX_IDLE`.** Another `.env` variable for Docker Compose. It applies to the sandbox and not to the volume, setting how long the sandbox keeps running once a turn is over. The default is 1 minute.